**Can `render.render(state)` take a dict I assembled from database rows, or does it check where the data came from?**

It can take that dict. In the hillclimb eval report tooling of the `claude-api` skill, the renderer that produces `report.html` has no opinion about the origin of its input. The condition is the dict's shape: it must match the hillclimb state schema (v2). At the top level, `metrics`, `variants` (baseline first) and `examples` are required, and each example needs `id`, `prompt` and `results`. Optional fields are shown when present and hidden when absent, so a minimal state with just those three top-level arrays renders fine. Database rows, spreadsheets or logs all work once your code has converted them to that shape.